**New to this API. When I list RBAC groups with Claude Code managed settings I only get 20 back. Can I ask for more at once?**

You can. Twenty is the default page size of `GET /v1/organizations/claude_code/managed_settings/rbac_groups`. The optional `limit` query parameter controls how many items come back per page, and it accepts values from `1` up to `100`:

```bash
curl "https://api.anthropic.com/v1/organizations/claude_code/managed_settings/rbac_groups?limit=100" \
    -H 'anthropic-version: 2026-10-21' \
    -H 'anthropic-beta: ce-claude-code-managed-settings-2026-10-06' \
    -H "Authorization: Bearer $ANTHROPIC_API_KEY"
```

Since `100` is the ceiling, a longer list still takes several requests: pass the response's `next_page` token as `page` to continue. This endpoint is part of the Claude Code Managed Settings API, a beta for Claude Enterprise organizations only.